A maintainer is reviewing new streaming code for the Anthropic C# SDK. The author handles each kind of content he knows about and raises an error for anything else, reasoning that surprises should be loud. She has to decide whether to approve it.

The contributor guide (CLAUDE.md in anthropics/anthropic-sdk-csharp) gives her grounds to ask for a change. Claude API responses can contain enum values, block types and fields that a given SDK version doesn't model. The guide's rule is to enumerate the cases the code handles and pass everything else through untouched, rather than throwing on unrecognized data.

The rule applies with most force in streaming and middleware code, because an exception there tears down the caller's response.